An agency maintains two clients' assistants: a tea shop on Claude Platform and a climbing gym on Claude Models on Google Cloud (Anthropic managed). Its developer links a Google Cloud bucket for each and notices that the first screen isn't the same.

The difference is intended. In Enterprise Frontier Safeguards (EFS, in beta), the **Connect storage** dialog for customer-owned storage depends on the platform. For the tea shop on Claude Platform, the developer chooses **Google Cloud Storage** as the provider. For the gym, there is no provider question, and the dialog arrives with a project number already entered: that of the project whose organization will use the bucket.

This doubles as a check on the Anthropic-managed Google Cloud offering. A provider question or a missing project number there signals the wrong organization. The remedy is to open the Claude Console from that project.